`zoom-whiteboard-mcp` is one of three MCP server connectors that come with the Zoom Plugin for Claude, a partner-built plugin in Anthropic's knowledge-work-plugins repository. The connector serves Whiteboard-specific MCP workflows. Its endpoint is `https://mcp-us.zoom.us/mcp/whiteboard/streamable`, which shares the host `mcp-us.zoom.us` with the plugin's `zoom-mcp` connector.